One Java method builds every request for a 3D-printing troubleshooting assistant, and only the model id changes between environments. The method never mentions reasoning, yet the developer finds that some environments work through a problem before replying and others don't.

On the Claude API, leaving `.thinking(...)` off `MessageCreateParams` means different things on different models:

- **Claude Opus 4.7 and Opus 4.8:** no thinking takes place.
- **Claude Opus 5:** thinking is on by default, so the request runs adaptive thinking, in which Claude decides when and how much to think.
- **Claude Opus 5.5, Claude Opus 5.6 and Claude Sonnet 5.6:** thinking is always on.

To get thinking from all of these models with one method, the developer states it in the Java SDK builder:

```java
.thinking(ThinkingConfigAdaptive.builder().build())
```

That line turns thinking on for Opus 4.7 and 4.8, and it equals the default on the other four models.